An engineering manager named Olu turned off automated pull request reviews last month, yet a developer mentions getting a review from Claude yesterday. Olu suspects that the switch failed.

The Compliance API explains how both can be true. In the response to `GET /v1/compliance/organizations/{organization_id}/settings`, the boolean `claude_code_review_enabled` (admin setting "Allow code review") reports whether Claude can review the organization's pull requests through Code Review. When it is false, members can still start reviews from Claude Code, so the developer's review does not show that the setting is broken. A related boolean, `claude_code_review_tips_enabled` ("Show tips on pull requests"), reports whether Claude adds tips about Code Review to pull requests. Olu can read the first value to confirm the enforced state and the second if the team asks about tips on their pull requests.